Before a planning meeting, a newly hired product manager learns that his predecessor left several boards and charts behind in Lucid. He does not need anything new drawn. He needs to find the right document, understand it quickly and pass it to a colleague.

The Lucid connector for Claude covers existing work as well as new diagrams. Its marketplace listing describes the integration as "a digital bridge" and names four things a user can do with existing Lucid documents from within Claude: search, retrieve, share and summarize them. Those four actions match his morning. With the connector added, he can ask Claude to search for the planning document, retrieve it, summarize what it contains and share it with his colleague, all inside the Claude conversation.